**Create Plugin Version (Claude API, beta)**

Create Plugin Version is a beta endpoint of the Claude API that adds a version to an organization-owned Plugin by uploading the new version's files. The new version becomes the one served to members unless the Plugin's served version has been pinned. Pinning is what the Update Plugin endpoint does when it changes which stored version is served.

```http
POST /v1/organizations/plugins/{plugin_id}/versions
```